Yuki joined a new company and copied over her usual Claude Code setup, including a proxy port for sandboxed traffic in her user settings. The port is ignored here, and some of her repository's sandbox settings no longer apply either.

A likely cause is that the organization set `sandbox.network.allowManagedDomainsOnly` to `true` in managed settings, which locks the sandbox's network allowlist to managed entries. While that key is `true`, Claude Code ignores some repository settings and auto mode's per-command allowed domains. In addition, only managed settings can set a sandbox proxy port, such as `sandbox.network.httpProxyPort`, so Yuki needs her administrator to configure it there.

With the key at its default of `false`, domains from other settings files can merge into the allowlist.